The Smartling MCP server, a plugin in the Claude marketplace, surfaces operational information from the Smartling translation management platform. Its listing says users can review vendor and translator assignments, word count reports and workflow details. The server can also list the projects, users and accounts found across a user's Smartling organization, with the results delivered in the AI assistant.